# Deciding who may start a set of plugin instructions

A release manager, Henrik, maintains two sets of instructions in his team's Claude Code plugin. One is a release checklist that he wants only a person to start. The other is background guidance meant for Claude to pull in, and he sees no reason for teammates to run it by hand.

Both are skills, meaning `SKILL.md` files saved in their own directories under `skills/`. A plugin skill in Claude Code can be invoked by Claude, by the user, or by both, and the skill's frontmatter controls which applies. Frontmatter is the block between `---` lines at the top of `SKILL.md`, the same place that holds `description`.

Henrik therefore makes the choice separately in each skill's own frontmatter. Once the edits are saved, he can check the files with `claude plugin validate .` from the plugin directory.